**The JSON config export**

**JSON config** is an option in the **Export** menu of Claude Desktop's in-app configuration window for third-party inference. The exported file has four uses:

- the Linux configuration file
- the response body for a bootstrap server
- a file to import into the Enterprise Admin Console
- a file that a user loads with **Import configuration…** on a device without MDM (mobile device management)

The API key appears in this file in plain text, so handle the file as you handle the key.